**When should the runner touch the disk?**

*First eval script ever! It runs my Claude app over all the inputs, collects the results in a list, and saves the list on the last line. Simple and tidy. Any catch?*

The catch is a crash. With a single write at the end, anything that stops the script mid-run takes every finished case with it.

Write each row at the moment its case completes. In the default layout that means adding one JSON object to `results.jsonl` per finished case. A crash then leaves the completed cases on disk. Pair this with resume that is idempotent on `(case, rep)`, the case plus its repetition number, so that a restart skips exactly what has already been written.